`strictPluginOnlyCustomization` and `allowManagedHooksOnly`, both set in Claude Code's HIPAA settings example (`settings-hipaa.json` in anthropics/claude-code), each take something away from developers. The first stops a developer's own skills, commands and agents from loading. While the second is set, the `/goal` command can't run. The example's README lists these under "What developers lose" and advises telling developers about such changes before deployment.